**When the company login service has maintenance**

The identity team at a university research lab takes its single sign-on service offline often for maintenance. Grace, who administers the lab's Claude apps gateway, wants to tell researchers what to expect in Claude Code during those windows.

The gateway signs people in through an identity provider (IdP). If the IdP goes down, three things follow. Existing sessions keep working until `ttl_hours`, the session lifetime, runs out. New logins fail. A session refresh gets a try-again answer and succeeds once the IdP is back.

A researcher whose session outlasts the window can keep working, while someone who needs a fresh login has to wait. Because the lab's maintenance windows are frequent, Grace sets a longer `ttl_hours` on the gateway. She also advises researchers to sign in before a scheduled window begins.